**One extra request before launching a sandbox**

Reading a session's file references takes a separate API call after work is claimed. The reason is that, in a Claude Managed Agents (beta) self-hosted environment, claiming work yields the session ID without the `metadata` that was attached to the session. Your `--on-work` handler or spawn script therefore can't find an S3 path or commit SHA in the work item alone. It closes the gap by retrieving the session with `GET /v1/sessions/{session_id}`, whose result includes the metadata.